**Q: Running the Claude LangChain RAG notebook in Colab, I get a message that `HF_TOKEN` doesn't exist in my secrets. Do I have to make a Hugging Face token before the data will load?**

No, that message is only a warning. For public models and datasets, Hugging Face authentication is recommended but optional. The saved output of the Claude Cookbook tutorial "Claude RAG agents with LangChain v1" (March 14, 2024) shows the same warning, followed by a successful download.

The Python loading code is:

```python
from datasets import load_dataset
dataset = load_dataset("jamescalam/ai-arxiv2-chunks", split="train[:20000]")
```

The `split="train[:20000]"` argument takes the first 20,000 rows of the training split, and the resulting dataset reports `num_rows: 20000`. If you want to authenticate anyway, create a token in your Hugging Face settings, save it as a Colab secret, and restart the session.